When an application tells Claude how extra data can be retrieved, Claude knows two things precisely: which information it needs, and how to ask the application for that information. The application's server receives a specific request that it can act on by fetching the data. Among the benefits of Claude's tool use, this one is called structured interaction.